**Outbound and inbound traffic in a Claude Managed Agents session (TypeScript SDK, beta)**

A client talks to a Managed Agents session through two methods in the `client.beta` namespace of `@anthropic-ai/sdk`. Everything the client says, whether a `user.message` or a `user.tool_confirmation`, travels through `client.beta.sessions.events.send(session.id, { events: [...] })`. Everything the agent and the session report comes back over Server-Sent Events from `client.beta.sessions.events.stream(session.id)`. Order matters: a stream carries only the events that happen after it opens, so it is opened first and the message is sent second.

Inbound events include the agent's prose and its tool calls. Prose arrives as `agent.message`, whose `content` is a list of blocks, and the text blocks are the ones to print. Tool calls arrive under three names, `agent.tool_use`, `agent.mcp_tool_use` and `agent.custom_tool_use`, and all three carry `evaluated_permission`. For a custom tool, that value settles whether the client runs the tool, while `event.name` and `event.input` say what was requested.

The two directions meet when `evaluated_permission` is `"ask"`. The call is paused, and the reply goes out through `send`:

```typescript
for await (const event of stream) {
  switch (event.type) {
    case "agent.message":
      for (const block of event.content) {
        if (block.type === "text") process.stdout.write(block.text);
      }
      break;
    case "agent.tool_use":
    case "agent.mcp_tool_use":
      if (event.evaluated_permission === "ask") {
        await client.beta.sessions.events.send(session.id, {
          events: [{
            type: "user.tool_confirmation",
            tool_use_id: event.id,
            result: (await approve(event)) ? "allow" : "deny",
          }],
        });
      }
      break;
  }
}
```

This excerpt omits the status cases that end the loop. The function `approve()` is the developer's own code: it consults a person or applies a rule. With nobody watching the run, the answer is `deny`, and answering `allow` to every paused call is never acceptable. The printing branch stays in the developer's loop even if the SDK's session tool runner, a helper that executes custom tools, is added, because that helper shows no messages.